# Choosing between thinking off and flexible effort on Claude Sonnet 5.5

Turning off up-front thinking on Claude Sonnet 5.5 costs some freedom, and it is best to weigh that before a conversation begins. The off switch on this model is `thinking: {"type": "between_tools"}`. The value `"disabled"` is refused with this message:

```text
To turn thinking off on this model, send "thinking": {"type": "between_tools"} instead of {"type": "disabled"}. The model does not think before responding. The short updates it writes between tool calls come back as thinking blocks.
```

| If your application needs | Send | Otherwise |
|---|---|---|
| No thinking before the reply | `between_tools`, effort `high` or below | `"disabled"` gets a 400 |
| `xhigh` or `max` effort | no `thinking` field, or `{"type": "adaptive"}` | 400: the effort level `is not supported when thinking is disabled on this model` |
| Different effort on different turns | no `thinking` field, or `{"type": "adaptive"}` | 400: `effort cannot change when thinking is disabled on this model` |
| One request body for several models | a `thinking` value that each model accepts, or none | 400: `"thinking.type.between_tools" is not supported for this model.` |

The two effort rows apply to any model that limits `output_config.effort` while thinking is off, whether through `"disabled"` or `"between_tools"`. On those models `"enabled"` is not a way to turn thinking back on, because they reject it. When an effort change is the problem, the error opens with `messages.N`, the position of the message that set the new level.

The last row matters for upgrades. No model besides Claude Sonnet 5.5 accepts `between_tools`, so a move to Claude Sonnet 5.6 means removing the field (`Thinking` in the C# and Go SDKs) or changing its value.